**How to confirm availability before you deploy a self-hosted worker for Claude Managed Agents**

In a self-hosted sandbox, a worker is a process on your own infrastructure that claims sessions from a queue and runs their tool calls. The prebuilt workers come with the `ant` CLI and with the Python, TypeScript and Go SDKs. Four checks tell you whether the feature fits your setup.

1. **Check the platform.** Self-hosted workers are delivered through the Managed Agents API. That API has beta status on the Claude API and beta status on Claude Platform on AWS, and both platforms cover all models.

2. **Check the model.** Model choice does not change the release stage. An agent on `claude-opus-5-6`, `claude-sonnet-5-6` or `claude-haiku-5-5` uses the same beta feature, because the prebuilt workers are in beta on every model.

3. **Record the beta header.** The required value is `managed-agents-2026-04-01`. Copy it exactly, including the date. A beta header is how the Claude API opens experimental features and new model capabilities to you before they join the standard API, so this value is your access to a feature that is not yet standard.

4. **Match the worker to your pattern.** An always-on worker polls the queue continuously and is available in both the `ant` CLI and the SDKs. A webhook-triggered worker wakes on the `session.status_run_started` event and is available only in the SDKs. Custom tools also need an SDK worker.

The first three results are the same whichever pattern you select in step 4: the status is beta, the platforms are the Claude API and Claude Platform on AWS, and the header is `managed-agents-2026-04-01`.